**Q: Each turn I tell Claude how many steps it has left, then strip that note from history so stale counts don't pile up. Is the stripping harmless for caching?**

The stripping is what breaks it. Claude API prompt caching needs the previous request's prompt to reappear unchanged as the start of the next one, and deleting the note changes the history from that point onward.

Use a turn-scoped system message: put the step count in a `"role": "system"` message inside `messages`, set `clear_at: "next_user_message"` on it, and leave it in the transcript on later requests. This needs the beta header `mid-conversation-system-clear-at-2026-08-21`.

It runs on the models that take mid-conversation system messages: Claude Opus 4.8, Opus 5, 5.5 and 5.6, Fable 5, 5.1 and 5.2, Mythos 5, 5.1 and 5.2, Sonnet 5.5 and 5.6, and Haiku 5.5.